**What is NumbersGame MCP? I saw it in the Claude marketplace and the name doesn't tell me much.**

NumbersGame MCP is a listing in the Claude marketplace on claude.com that links Claude to two accounting products, QuickBooks Online and Xero. With it, you can both query and update those books from Claude. The listing sums up its scope as invoices, bills, reports and reconciliations, in its own words: "Query and update QuickBooks Online and Xero from Claude — invoices, bills, reports, and reconciliations." The listing also calls the product Numbers Game, and it carries an "Add to Claude" button.